Metadata about each decoded property sits apart from the values themselves in Anthropic Go SDK responses. For a property such as `Owners` on a sample response `res`, the value is `res.Owners`, while a matching entry can say whether it decoded properly (`.Valid()`) and what JSON arrived (`.Raw()`). Properties unknown to the struct get entries in an `ExtraFields` map. All of these entries have type `respjson.Field` and live under the struct's `JSON` field, tagged `json:"-"`.

```go
// res decoded from {"owners": 1, "name": null}
res.JSON.Owners.Valid() // true
res.JSON.Owners.Raw()   // "1"
```